While wiring up an agent for a weather dashboard, a developer writes a helper that builds a sandbox folder name for every GitHub repository she attaches, assuming a location is mandatory.

Claude Managed Agents (beta) supplies one already. On a `github_repository` session resource, which mounts a repository into a cloud sandbox, `mount_path` is optional and defaults to `/workspace/<repo-name>`. The Java and PHP SDKs call the field `mountPath`, and C# and Go call it `MountPath`. This Python request omits it, using an `anthropic.Anthropic()` client and an existing agent and environment:

```python
session = client.beta.sessions.create(
    agent=agent.id,
    environment_id=environment.id,
    resources=[
        {
            "type": "github_repository",
            "url": "https://github.com/org/repo",
            "authorization_token": "ghp_your_github_token",
        },
    ],
)
```

The repository is named `repo`, so it mounts at `/workspace/repo`. She sets `mount_path` only when she wants a different location.